Which models can operate a website, and where can such an agent live? A team building a scholarship finder for students has to settle both before writing code. Their plan was to have Claude open university financial aid pages from inside Managed Agents.

That part of the plan has to change. Claude's browser use tool (`browser_toolset_20260801`), which lets Claude drive a browser the developer's application runs, isn't available in Managed Agents. The team instead declares it in the `tools` of its own Claude API requests and executes the requested actions itself.

The supported models are:

- Claude Opus 4.8 and later
- Claude Sonnet 5 and later
- Claude Haiku 5.5
- Claude Fable and Claude Mythos models

An Opus version older than 4.8 or a Sonnet version older than 5 falls outside that list, so the team picks its model from these families.